An infrastructure-setup agent keeps a checklist through a custom todo list tool. The developer notices that the checklist gets written first and the stronger model's guidance arrives afterward, so the steps never reflect it.

The fix is ordering. The Claude advisor tool (beta, type `advisor_20260301`, header `advisor-tool-2026-03-01`) lets the executor model, which does the work, get a plan from a higher-intelligence advisor model. When an agent also exposes planner-like tools, the developer should prompt the executor to call the advisor before them, so the advisor's plan funnels into those tools.

Anthropic's suggested system prompt for coding tasks reinforces the early call with the instruction "Call advisor BEFORE substantive work". The sentence pointing at a particular planner tool is the developer's to add. For this agent it could read:

```text
Call advisor before you use the todo list tool, and build the list from its plan.
```